An application that mirrors the memories of a Claude Managed Agents memory store should not wait for per-memory deletion notices, because none are sent when the store is deleted. The deletion cascades to every memory and version silently, and a single store-level webhook reports it. That webhook is `memory_store.deleted`, and it is the cue to drop the whole local mirror of that store. It also arrives when the store being deleted had been archived earlier.